To emphasize text in a Slack announcement, the correct markup is one asterisk on each side, `*bold*`, and not two, as in `**bold**`. Secondary emphasis is written `_italic_`, and a callout is marked with `>`. These conventions belong to mrkdwn, Slack's formatting syntax, and they are spelled out in the `draft-announcement` command of the partner-built Slack plugin in the anthropics/knowledge-work-plugins repository.